Ramp's approach to building agent harnesses, the systems built around a model, is to aim at the next model or the one after it instead of the current one, according to CTO Rahul Sengottuvelu. In an Office Hours talk with Boris Cherny, he said the team learned to step back and wait out shortcomings, since it kept removing scaffolding once the model had outgrown the harness. He added that Ramp is not perfect at this and must still make the product work today, "because otherwise we won't have a business."